# Decision guide: a Claude Code response timed out, stalled or dropped

Claude Code has several similar-sounding messages for a response that fails to arrive in full. The exact wording decides which topic of the Claude Code error reference to read.

**Does the message say `Request timed out`?** Read the rest of it. If it mentions your internet connection, treat it as a network error. Without that mention, it is a server error.

**Does it say `API Error: Stream idle timeout - no chunks received`?** Look under streaming idle watchdogs. If you are behind a Claude apps gateway, look instead at the topic on long thinking that ends in proxy timeouts.

**Does it describe a response that broke off partway or arrived damaged?** These messages are server errors:

- `Server error mid-response. The response above may be incomplete.`
- `Connection lost mid-response`
- `Your computer went to sleep mid-response`
- `Response stalled mid-stream`
- `Part of the response never arrived`
- `The response stream was malformed`

**Does it describe a failure before a response was produced, while thinking, or while the computer was asleep?** These messages are covered under automatic retries:

- `Connection lost before a response was produced`
- `Connection closed while thinking`
- `Response stalled while thinking`
- `Connection lost while your computer was asleep`

Automatic retries also covers one message that has no connection wording: `The model's tool call could not be parsed (retry also failed).`

The endings matter more than the openings. `Connection lost mid-response` is a server error, while `Connection lost before a response was produced` falls under automatic retries. The two sleep messages split the same way: `Your computer went to sleep mid-response` is a server error, and `Connection lost while your computer was asleep` is an automatic retries message.